**When a Claude Tag admin needs an Owner to add an MCP server**

Sometimes a Claude Tag admin wants to connect an MCP server that the picker doesn't list and finds no option to enter its URL. The fix is to ask an Owner to add that server for the whole organization. This situation arises when the admin has chosen the **MCP Connector** credential type on a custom connector but the **Add custom connector…** choice isn't shown.